An agency reuses one project-assistant agent across many clients, each with its own Asana, GitHub or Linear account. The developer looks for a place in the agent definition to paste an access token and finds none. In Claude Managed Agents that absence is deliberate.

Those services are reached through MCP (Model Context Protocol) servers, which expose standardized third-party capabilities to the agent. Their configuration is split in two. Agent creation declares which servers to connect to in the `mcp_servers` array, giving `type`, `name` and `url`; the array has no auth field. The OAuth credentials live in a vault, a credential store that Anthropic manages on your behalf, attached with `vault_ids` when a session is created. The split keeps secrets out of reusable agent definitions, so the agency keeps a single agent and picks a client's vault per session.